Claude Opus 5.5, which has a 1M-token context window, became the model behind Firecrawl's Claude Tag within two days of the model's September release. Claude Tag is Anthropic's agent for team channels, and Firecrawl had previously run it on Claude Opus 5. Anthropic's Firecrawl case study gives three reasons for the switch: Claude Opus 5.5 is faster, does better work and costs less to run.